**Q: Our config tooling symlinks `/etc/claude-code/managed-settings.json` to a file elsewhere on disk, and now `claude doctor` shows a warning about it. Is the policy being ignored?**

The policy is still in force. Any of Claude Code's file-based managed policy files can be deployed as a symbolic link, and Claude Code reads whatever file the link leads to.

The warning appears when the link leads outside the system directory, which is `/etc/claude-code/` on Linux and WSL, or when Claude Code can't confirm that the link stays inside it. In either case the policy applies, and a warning naming the file shows up in both `/status` and `claude doctor`. To clear it, point the link at a target inside the system directory.